**Key attachment is permanent in EFS**

Key attachment connects a customer's registered encryption key to a workspace linked to that customer under Enterprise Frontier Safeguards (EFS) on Claude Platform, and it is permanent. Anthropic keeps a record of the key, and the platform can't delete that record. Archiving the workspace doesn't make deletion possible, and neither does also deleting the customer's user profile. An Organization Admin should weigh this before creating the linked workspace with a key selected.